**Q: Dozens of workloads in our Entra tenant can request tokens for the same audience. How do I let only one managed identity through to the Claude API?**

Put that identity's object ID in the `match` block of your Anthropic federation rule, alongside the audience and your tenant ID:

```json
"match": {
  "audience": "<APP_ID>",
  "claims": {
    "oid": "9f8e7d6c-1a2b-3c4d-5e6f-...",
    "tid": "<TENANT_ID>"
  }
}
```

`oid` is the managed identity's **Object (principal) ID** from Azure, and `tid` is the Microsoft Entra tenant ID. For v2.0 tokens, `<APP_ID>` is the client ID of the audience app registration. A tight `oid` match is what limits which identities can exchange a token for an Anthropic access token.